**`isolation: worktree` for Claude Code subagents**

Setting `isolation: worktree` on a Claude Code subagent makes it run in its own git worktree. With the setting in place, the subagent's Bash and PowerShell commands fail with an error whenever their working directory resolves to your main checkout. It is a frontmatter field in the subagent file:

```markdown
---
name: code-reviewer
description: Reviews code for quality and best practices
isolation: worktree
---
```